`pd-get_property_characteristics` and `pv-get_property_value` are two of the 21 tools in Cotality's MCP server, which the Claude marketplace lists for access to Cotality's property and location intelligence. The first is the tool for property characteristics, and the second is the tool for property value. Each is the only tool under its prefix, `pd-` in the first case and `pv-` in the second.